**Incident review: a Claude agent returned while a tool call was still running**

*Summary.* An inventory assistant built on the Claude Messages API with the Anthropic Python SDK and `claude-opus-5-6` began treating turns as finished too early after the team introduced async tools, where a tool call can still be running when Claude's response stops.

*The code in production.* `stop_reason` is the response field that says why generation ended, and `execute_tools` is the team's own helper.

```python
def complete_tool_workflow(client, user_query, tools):
    messages = [{"role": "user", "content": user_query}]

    while True:
        response = client.messages.create(
            model="claude-opus-5-6",
            max_tokens=1024,
            messages=messages,
            tools=tools,
        )

        if response.stop_reason == "tool_use":
            tool_results = execute_tools(response.content)
            messages.append({"role": "assistant", "content": response.content})
            messages.append({"role": "user", "content": tool_results})
        else:
            return response
```

*What was ruled out.* Message order was correct. The assistant turn that requested the tools is appended first, and the results follow it in a message with the `user` role.

*Cause.* The `else` branch returns as soon as `stop_reason` is anything other than `tool_use`. With async tools, a response can end with `end_turn` while a call is still in progress, and the result of that call has to be sent once it is ready. This loop has already exited by then, and it was never designed for async tools.

*Fix considered and rejected.* One engineer proposed the SDK tool runner, which executes tools automatically and manages the `tool_use` loop, result formatting and retries in much less code. It is the better choice than manual handling for most use cases, but it lacks async tool support too, so it would not have fixed this failure.

*Actions.* The inventory assistant gets a loop built specifically for async tools. The team's other agents, which use no async tools, move from the hand-written loop to the tool runner.